**Text tokens per page, ballpark? Any PDF fee on top?**

*40-page report, Claude API.*

Expect each page's extracted text to use 1,500–3,000 tokens in the typical case, with content density deciding where a page falls. For 40 pages that works out to roughly 60,000–120,000 text tokens. Those tokens are billed at standard Claude API pricing, and no additional PDF fee is charged.

That range covers text only. Each page is also processed as an image, which adds up to 1,568 visual tokens per page on every model. To move from a typical range to an estimate for your actual report, use the token counting feature.